**Two ways to shape a skill on skills.sh: writing and adapting**

Andrew Qu, Vercel's Chief of Software, built skills.sh as a place to discover agent skills (packaged knowledge for AI agents, following Anthropic's open Skills spec) and pull them into a codebase. In an interview with Anthropic he described people who write skills from their own expertise and people who rework skills written by others.

| | Writing a skill | Adapting a skill |
|---|---|---|
| Qu's example | A marketer who had never written a line of code until he used Claude Code | People who pull Anthropic's front-end design skill into their own repo |
| Starting point | Everything the author knows about marketing | A local copy of the original skill |
| Content | SEO, audits, backlinks, and when to look for what | The part on composing CSS classes, replaced by Tailwind users with how they compose classes in Tailwind |
| Outcome | A couple of skills in the skills.sh top 100, according to Qu at the time | A personalized skill built on the original's best practices |

On the writing side, Qu said the marketer produced some of his favorite skills and was one of the few authors who isn't a developer-tools or framework person. The case illustrates what surprised Qu most: non-developers wrote some of the most popular skills on the registry.

On the adapting side, the mechanism is the install itself. Each installation from skills.sh gives the user a local copy that can be edited to suit the codebase and its libraries. Qu said this was intended from the start. Downloaded knowledge should be good by default, then evolve until it serves its user better than the defaults would.